**Check capacity before shifting production traffic off Claude Opus 5**

Token volume that fits within an organization's limits on `claude-opus-5` may not fit on `claude-fable-5-2`, even when the organization stays at the same tier. At every tier, Claude Fable 5.2 has lower token limits than Claude Opus 5, and the two models don't share a limit. For that reason, reviewing rate limits belongs ahead of the production cutover when migrating Claude API traffic from Claude Opus 5 to Claude Fable 5.2.